Role order in the Claude API `messages` array has one fixed point and one allowance. The fixed point is the first entry, whose role must be `user`. The allowance concerns what follows: two or more messages in a row may share a role, and the API merges them into a single turn. In the Claude TypeScript SDK, this array is therefore valid even though it does not alternate:

```typescript
const messages: Anthropic.MessageParam[] = [
  { role: "user", content: "Here is my draft title: Winter Gardens." },
  { role: "user", content: "Suggest a subtitle for it." },
];
```